`sc.pp.highly_variable_genes` is the scanpy function that the scvi-tools integration reference in Anthropic's bio-research plugin calls before training scVI. It selects highly variable genes (HVGs) with batch taken into account through `batch_key="batch"`, reading from the `counts` layer. The call asks for the top 2000 genes with the `seurat_v3` flavor, and the dataset `adata` is then subset to those genes.

```python
sc.pp.highly_variable_genes(
    adata,
    n_top_genes=2000,
    flavor="seurat_v3",
    batch_key="batch",
    layer="counts"
)
adata = adata[:, adata.var["highly_variable"]].copy()
```